**What's on the roadmap for LG CNS Build Factory?**

LG CNS Build Factory is the company's turn-key software development service, powered by Claude Code, for modernizing decades-old enterprise systems. In Anthropic's customer case study, LG CNS said it plans to develop the service into a rigorous, verifiable modernization discipline. It named three planned investments: deterministic validation through decision-making, automated quality measurement against golden datasets, and a harness that improves itself over time. The harness is the engineering orchestration layer that LG CNS's Build Center built around Claude Code, connecting legacy analysis, business logic extraction, code generation, testing, verification, and quality management. These three items were stated as plans, not as delivered features.